Moving from a self-hosted cluster to a cloud-managed one, the engineer behind a concert-venue seating tool copies over the routes that point Claude at in-cluster MCP servers. The new provider hands out Service addresses from an unfamiliar range.

That range deserves a check before installing the Anthropic Helm chart for MCP tunnels on Claude Platform (research preview, access by request). The Service CIDR is the address block a cluster uses for its Services, and some managed Kubernetes distributions allocate it outside the standard private ranges. This affects upstream IP validation for routes that target in-cluster Services.

The setting to add in that case is `gateway.config.upstream.allowed_ips`, placed in `values.yaml` next to `gateway.config.routes` under the same `gateway.config` block.